**The `useAutoModeDuringPlan` setting**

`useAutoModeDuringPlan` is a Claude Code setting, on by default, that affects shell commands in plan mode. When it's on and auto mode is available, the auto mode classifier model reviews those commands instead of asking you to approve them, apart from some critical-path removals. Interactive terminal sessions with bypass permissions available follow a higher-priority rule, under which commands can skip both classifier and prompt. From February 16, 2027, permission prompts can replace the classifier's review in some sessions on Claude Code v2.1.348 or later.